**What `vN/progress.txt` contains**

`vN/progress.txt` is a copy on disk of the status line that the eval scaffold prints every 30 seconds during a `/claude-api hillclimb` run on a Claude-powered app. The line has this form:

```
k/N done ... ~Ns left
```

It gives the amount completed so far and an approximate number of seconds remaining. When the user asks about a run in progress, the session answers in one line taken from it, without narration.